**Q: I've fixed the key names in our Claude Desktop managed configuration. Were any values deprecated too?**

Yes. Claude Desktop v1.40609.0 (2026-08-27), in a breaking change listed for third-party (3P) deployments, deprecated these values, accepted until October 7, 2026, 12:00 PM Pacific Time:

- For `inferenceGatewayAuthScheme` set to `sso`, use `inferenceCredentialKind: "interactive"`.
- For `inferenceGatewayAuthScheme` set to `auto`, remove the key, because `bearer` is the default.
- Header maps written as strings or lists in `inferenceCustomHeaders`, `otlpHeaders`, `otlpResourceAttributes` and `bootstrapHeaders` must become JSON objects.
- The `ask-session` tool-permission value in `builtinToolPolicy`, `managedMcpServers[].toolPolicy` and `orgPluginSettings[].tools[].permission` becomes `ask`.

The replacement for `sso` looks like this:

```json
{ "inferenceCredentialKind": "interactive" }
```